# Scheduling example: running the ZDR work in parallel with a Claude API user profile rollout

A project lead has two groups available, engineers and a business team, and wants to know whether the business team must wait for engineering. The company is adopting user profiles, the Claude API feature that lets Anthropic separate the traffic of each end customer (a customer who uses Claude through the company's platform). It also offers those customers zero data retention (ZDR) in promptable offerings on certain models, which is the condition that adds a third step to setup.

| Track | Work | Can start |
|---|---|---|
| 1 | Create a user profile per end customer and send its ID on every request for that customer | Now |
| 2 | Check that end customers' requests carry a user profile ID | As the second setup step |
| 3 | Complete the ZDR step | Before tracks 1 and 2 are finished |

The business team doesn't have to wait. The ZDR step can begin while profile creation and the ID check are still unfinished.

Inside track 3, order does matter. The company first accepts terms that cover its end customers' traffic. After that, it checks which end customers are eligible and splits its traffic into workspaces.

One fact could remove a task from the plan. Anthropic tells some organizations that their end customers apply to Anthropic for ZDR. If this company has been told that, the lead deletes the eligibility check from track 3, because the company doesn't check those customers itself.